PHP teams that need Claude on Amazon Bedrock without managing AWS credentials can authenticate with a bearer token. In the Anthropic PHP SDK, the token and a region such as `us-west-2` go to a static constructor on the Bedrock client class, and the result sends messages to a model ID such as `us.anthropic.claude-opus-4-6-v1`. That constructor is `withApiKey`, on `Bedrock\Client` under the `Anthropic\Bedrock` import.

```php
<?php

use Anthropic\Bedrock;

$client = Bedrock\Client::withApiKey('your-bearer-token', 'us-west-2');

$message = $client->messages->create(
    maxTokens: 1024,
    messages: [
        ['role' => 'user', 'content' => 'Suggest a name for a recipe app.']
    ],
    model: 'us.anthropic.claude-opus-4-6-v1',
);
```